**Did anyone intend this rewrite?**

That question sorts the edits that Claude API request code makes to earlier turns, which invalidate later `thinking` blocks on preserved-thinking models such as Claude Mythos 5.2 and Claude Haiku 5.5. If nobody meant the edit to happen, take it out of the code. If it serves a purpose, such as telling the model that the working directory changed, keep the purpose and change the mechanism, for example by sending a new appended message. Anthropic's agent products use these same shapes, called append-only forms.